One credential is enough to gather events from a Claude Enterprise parent organization and every organization linked to it. Two settings on the Compliance Access Key make that work. The key has to cover the parent organization rather than a single organization, and it has to carry the Compliance API scope for reading the Activity Feed, `read:compliance_activities`. When reading the feed is an audit pipeline's only job, select that scope and nothing more.